A hand-kept list of older model names lives in a script at a home-inspection report writer, where it is used to total the traffic still going to earlier Claude releases. The list keeps falling out of date.

One filter can replace it when the cutoff is February 2026. Models released before then, prior to Claude Opus 4.6 and Claude Sonnet 4.6, don't support the `inference_geo` request parameter, so the legacy Usage and Cost API reports their geo as `"not_available"`. That value also works as a filter:

```bash
curl "https://api.anthropic.com/v1/organizations/usage_report/messages?\
starting_at=2026-02-01T00:00:00Z&\
ending_at=2026-02-08T00:00:00Z&\
inference_geos[]=not_available&\
group_by[]=model&\
bucket_width=1d" \
  -H "anthropic-version: 2026-10-21" \
  -H "x-api-key: $ANTHROPIC_ADMIN_KEY"
```

Grouping by model shows which older models account for the usage. The endpoint is for Claude Console organizations with Admin API credentials; new integrations should use the beta Usage and Cost Analytics API.